Mateo's requests to Claude Code tend to read "make search faster" or "the button looks off". Afterwards he can't say whether the job is finished, because he never said what finished meant.

Examples in the Claude Code prompt library state the target exactly. For performance, the prompt gives a metric with its current and desired values:

```text
optimize the search query to bring p95 latency from 2s down to under 500ms
```

For a visual bug, it names the element, the amount and the place:

```text
the login button extends 20px beyond the card border on mobile. fix it.
```

For moving code to another language, it says what must stay the same:

```text
port this Python module to Rust, keeping the same public API and test behavior
```

Mateo rewrites his requests in these shapes, using his own measurements and component names.